**Web fetch and web search bring a sandbox with them**

Web fetch and web search, two tools on the Claude API, enable code execution automatically. For an application that already supplies a client-side shell tool, the consequence is a second place where code can run: Anthropic's sandboxed container, separate from the developer's own environment. Claude has to tell these two apart, which makes system prompt instructions describing the difference especially important in this combination.